For everyday edits, a database developer keeps her Claude Code session at a modest effort level. Her query-planning helper tackles harder problems, and she has been changing the session setting before each use. The helper is a custom subagent, so the `effort` frontmatter field can hold its own level.

```yaml
---
name: query-planner
description: Analyzes slow queries and proposes indexes
effort: high
---
```

The options are `low`, `medium`, `high`, `xhigh`, and `max`, and which ones are available depends on the model. The value applies when the agent runs as a subagent, where it overrides the session effort level. One setting outranks it: the field does not override the `CLAUDE_CODE_EFFORT_LEVEL` environment variable. If her `high` setting seems to have no effect, that variable is worth checking in her shell.